# Ultrareview in Claude Code: a cloud review before merge

Ultrareview is the deep, multi-agent code review in Claude Code. Its job is to find bugs in a branch or pull request, and to verify them, before the change is merged. It is a research preview, which means that the feature, its pricing and its availability may change based on feedback.

The command that starts it is `/code-review ultra`. On an account where ultrareview is available, `/ultrareview` works as an alias. Once the command runs, Claude Code launches a fleet of reviewer agents in a cloud sandbox, as a cloud session on Anthropic's infrastructure.

Three properties separate it from the local `/code-review` command:

- **Higher signal.** Each reported finding has been independently reproduced and verified, so the results concentrate on real bugs instead of style suggestions.
- **Broader coverage.** A larger fleet of agents explores the change in parallel and surfaces issues that a local review can miss.
- **No local resource use.** All of the work happens in the sandbox, and the terminal remains free for other tasks.

The simplest invocation takes no argument and works in any git repository:

```text
/code-review ultra
```

In this form the subject of the review is the diff between the current branch and the default branch. Uncommitted and staged changes are part of that diff.

An interactive terminal session shows a confirmation dialog before anything launches. The dialog states the review scope, which for a branch review includes the file and line count, along with either the remaining free runs or the estimated cost. After the user confirms, the review proceeds in the background and the session stays usable.